Which Claude subscriptions include credits for the Claude API? Three do, and the credits they include are monthly. Holding such a plan is the condition, and the step the holder takes is to claim the credits that come with it. The qualifying plans are Claude Max, Claude Ultra, and Claude Team, so a developer on any of the three has included API credits to claim.